**Q: The marking comes from an EU law, and I'm using Claude Code outside Europe. So my output isn't marked, correct?**

That assumption is wrong. Anthropic's commitments come from the EU AI Act's Code of Practice on Transparency of AI-Generated Content, but Claude's machine-readable marks apply wherever Claude is offered, worldwide. These marks are watermarks embedded in text and Content Credentials (C2PA metadata) on generated files.

Claude Code is covered too. Marks apply to output from supported models across Claude Platform (the API), Claude, Claude Code, Claude Cowork, and Claude Tag. Two conditions limit this: the model has to be one that supports marking, and some platforms or features may not support certain marking types. Your region is not one of the conditions.